**I'm new to IP work. Our engineers keep sending me invention disclosures and notes on R&D problems, and I'm unsure how to spot what could be patented. Can the Patsnap IP Plugin help?**

The Patsnap IP Plugin for Claude includes a skill for this called `ip-innovation-harvesting`. It is intended for turning real R&D problems, proposals or invention disclosures into patentable ideas. The skill keeps the facts that you supply and compares them with prior art. It then lists the differences it finds, along with the experiments that are still needed. Your engineers' disclosures and problem notes match the inputs that the skill's description names.